Records can be missing from the period when your key management service was down, because Anthropic doesn't keep records it was unable to encrypt during that outage. Earlier stored data isn't altered by the event. This happens on Claude Platform workspaces that use a customer-managed key (CMEK), the key you hold in AWS KMS, Google Cloud KMS, or Azure Key Vault. One route to CMEK, Enterprise Frontier Safeguards, is a beta feature.